**Q: My first connection attempt failed, and now clicking Reconnect skips the Continue with Claude box entirely. Would pasting my server in as a custom connector bring it back?**

No, both paths skip it. Claude displays no **Continue with Claude** dialog box, the beta sign-up prompt for people adding your connector, when the connector's button reads **Reconnect** or **Re-authorize**, which can happen after a failed connection. It also shows none when the server was added as a custom connector. A third connector-related case is a form that the connector displays in Claude before it connects, such as a region picker, a field for a server URL, or another required field. The connector's test page on claude.ai displays the dialog box at each click of **Connect** or **Test again**.